Long calls can be cut during one kind of MCP tunnel migration in Claude Enterprise, even though the tunnel comes through with the same ID, domain, and connectors. The starting release has values and image names of its own, which is why the Anthropic account team provides the steps and should hear from the administrator before any token is created or any upgrade begins. This describes the move off a `3.0.0-alpha` release.